After investigating a Safety Case and confirming misuse, the holder of an Enterprise Frontier Safeguards (EFS) bucket on Amazon Bedrock records that finding in the response file, `review-responses/CASE_ID.json`. No more than four confirmed categories are listed, taken from the ones on the Case itself, and `other` serves as the fallback if none applies. Those values go in `policy_categories`, and the finding itself is expressed by giving `determination` the value `violation`.